Tasting notes for a vineyard's wine club are generated by Claude Sonnet 5.6 through a cloud platform. The developer switches the model to Claude Opus 5.6 for the autumn release, changes nothing else, and receives a 400 saying "In order to access this model, your organization or workspace must have data retention enabled."

Claude Opus 5.6 has the same 30-day data retention requirement as the Fable 5/5.1/5.2 and Mythos 5/5.1/5.2 models. Below that period it returns this `invalid_request_error`, unless Anthropic has authorized the organization to use Claude Opus 5.6 with zero data retention (ZDR). Claude Sonnet 5.6 has no such requirement, which explains why the earlier calls succeeded, and neither does Claude Opus 5.5.

On a cloud platform, 30-day retention may need turning on, so that setting is the place to start. Staying on Claude Sonnet 5.6 or using Claude Opus 5.5 also avoids this error.